Three tool identifiers matter for Claude Opus 4.8 agents that act on a screen. `computer_toolset_20260801` is a toolset for computer use, the capability in which the model operates a computer. `computer_20251124` is a tool version that also provides computer use on this model. `browser_toolset_20260801` is the browser use tool, which serves tasks inside webpages. Claude Opus 4.8 supports all three on Claude Platform.